**I keep opening the app to see whether my long test run is done. Can Claude Code just ping my phone?**

Yes, while Remote Control (the link between the Claude mobile app and a Claude Code session on your computer) is active. Claude can send a push notification when a long-running task wraps up or when it needs you to make a decision. You can also request one directly in your prompt:

```text
notify me when the tests finish
```

Two toggles in `/config` cover these mobile push notifications. If you use projects, the conversations where Claude coordinates parallel threads of work, you can turn on push notifications for those as well.